Setting `deletion_protection` to `false` has to happen ahead of the apply that destroys or replaces a resource managed by the Anthropic Terraform provider. The provider consults state for this argument, so one apply can't disable protection and destroy the resource as well. Apply the change below on the resource first, and carry out the destruction or replacement afterward.

```hcl
deletion_protection = false
```